Coordinate scaling is the step in a Claude computer use integration that converts the model's click position back to the real screen. Anthropic's May 13, 2026 guide, covering the Claude 4.6 family and Claude Opus 4.7, explains that after a screenshot is resized, the model returns coordinates in the display resolution the developer specified. The developer must scale them to the actual screen resolution before executing the click:

```python
# Your screen is screen_w x screen_h
# You sent a screenshot resized to display_w x display_h
scale_x = screen_w / display_w
scale_y = screen_h / display_h

screen_x = int(api_returned_x * scale_x)
screen_y = int(api_returned_y * scale_y)
```